To learn which toolchain version a legacy system pins, where its dependencies really come from and what a naive build would skip, the code-modernization plugin for Claude Code sends Claude to whatever already builds the system. Pipeline files include a `Makefile`, build JCL procs, `.gitlab-ci.yml`, `.github/workflows/`, a `Jenkinsfile` or `azure-pipelines.yml`. Configuration includes a private-registry `pip.conf` or `.npmrc`, `.mvn/`, `settings.xml`, a parent POM, `nuget.config` and `Directory.Build.props`. From these Claude is to quote the version and the dependency source, and to flag bespoke machinery such as a homegrown binary-resolution scheme. The step is Check 3a of `modernize-preflight`.